Claude Meetings is an Anthropic feature that brings Claude into Google Meet calls. Anthropic announced on November 12, 2026 that it was available in beta. At the time of the announcement, the feature was rolling out on two account types, the Claude Team plan and the Claude Enterprise plan. The changelog entry carried the headline "Claude Meetings is now available in beta."